**Q: My understanding is that the dcf-model skill rolls revenue forward from the latest actual figure, one year's growth on top of the prior year. Have I got that right?**

A: Yes. In the dcf-model skill from the model-builder plugin in Anthropic's financial-services repository, Claude starts with the latest actual revenue, either the last twelve months (LTM) or the most recent fiscal year, and applies a growth rate for each projection year of the discounted cash flow model:

```
Revenue(Year N) = Revenue(Year N-1) × (1 + Growth Rate)
Growth %(Year N) = Revenue(Year N) / Revenue(Year N-1) - 1
```

The skill asks for both views in the projection: the dollar amounts and the calculated growth percentage, which the second formula derives from the revenue line itself.